**Rules that `claude_apps` tags share with project tags**

`claude_apps` tag parameters include chat and session tags in reports from Claude Platform's Usage and Cost Analytics API (beta header `analytics-usage-cost-2026-08-24`). Three sets of project tag rules apply to them as well:

- **Request logs:** A filter's keys and values are part of the URL, so they can appear in request logs.
- **Keys and values:** For example, values are case-sensitive and keys aren't, and a request can filter by up to 20 tag values.
- **Parent organization keys:** Grouping or filtering by these tags with a parent organization's key returns a `400` error.